A brief API overload could end an agent loop while a slow tool, such as a test run, is still working and its result hasn't been sent to Claude. Allowing more attempts per request guards against that. Up to 10 retries, compared with the Anthropic SDK's default of 2, is the setting chosen for this purpose in Anthropic's example Python async tool loop for the Messages API.